**`anthropic-beta` header and the per-call `betas` argument**

The `anthropic-beta` header is where cURL requests carry `self-hosted-files-2026-12-09`, the beta that a self-hosted Claude Managed Agents server requires for its preview Files API. With the SDK, pass the beta on each call instead of setting it once on the client. SDK session calls add the Managed Agents beta for you. A Python call looks like this:

```python
betas = ["managed-agents-2026-04-01", "self-hosted-files-2026-12-09"]
files = client.beta.files.list(scope_id=session_id, betas=betas)
```

Send the files beta to your server only, because the hosted service refuses it.